Three shifts of cooks share one iPad running a kitchen-prep app that asks Claude to scale recipes. The developer wants each cook to see only their own saved conversations, and she hoped that the credential used to reach the Claude API would tell the cooks apart.

It will not. The app authenticates with App Attest, through the Claude for Foundation Models Swift package (beta, requires the OS 27 betas). App Attest identifies the app: an installation proves that it is a genuine build of the registered iOS or macOS app, and receives a short-lived access token. That token carries no end-user identity and says nothing about the person holding the device.

Per-user logic has to be handled in the app itself, so recognizing each cook and separating their histories is code that she writes.